**Q: I want to try the Cookbook's audio-to-interview-questions notebook tonight, but I don't have a recording online anywhere. Am I stuck? And once it works, am I limited to some approved list of files?**

You can run it right away. The Claude Cookbook's Deepgram notebook (Python, published April 10, 2024) comes with a sample file from Deepgram already filled in as the default value of the `AUDIO_FILE_URL` variable:

```python
AUDIO_FILE_URL = "https://static.deepgram.com/examples/nasa-spacewalk-interview.wav"
```

Leave that line unchanged, add your Deepgram API key, and the notebook will transcribe the sample. There is no approved list: you can use any audio file you wish, as long as it is hosted on a server and reachable by URL. To switch, replace the address in `AUDIO_FILE_URL` with your own and run the transcription cell again.